A third to half fewer steps, with significantly fewer tokens used along the way, is the figure Lovable gave for Claude Opus 5.5. In a quotation on Anthropic's Claude Platform page, Lovable tied this to three behaviors: the model "gathers context once, makes fewer and more complete edits, and doesn't get stuck retrying". The result for its builders, by Lovable's account, is faster builds at unchanged quality.